Once nobody needs a Claude Enterprise MCP tunnel any longer, the remaining task is to take it away, and that is the only time to do so. An engineer who has just seen a test tool call succeed on a Docker Compose host should therefore stop there if the tunnel is meant to stay in use. For this kind of deployment, cleanup means removing the tunnel.